**Q: I'm adding an MCP server to my Claude Code plugin and have no idea how login should work. Is there official guidance on the options?**

Yes. The plugin-dev toolkit in the anthropics/claude-plugins-official repository has an mcp-integration skill, and that skill includes an authentication reference for MCP (Model Context Protocol) servers in Claude Code plugins. It covers four approaches: automatic OAuth, token-based authentication through Bearer tokens, API keys or custom headers, environment variables for stdio servers, and dynamic headers produced by a helper script. Which methods apply depends on the server type and on what the service requires. The reference advises picking the method that best fits your use case and your security requirements.